**Is there any way to tell whether people at my company actually use a skill in Claude, or how often I've run it myself?**

Yes, on Team and Enterprise plans. A skill's page in the Claude apps can show **Adoption** and **Activity** figures, which cover how much your organization has used that skill. For your personal usage on those same plans, open the skill from your own skills list (claude.ai/customize/skills/yours), where the page can also show a **You** figure for your own runs. These figures can appear on a skill's page, so don't expect them on every one.